**We resell an AI product to lots of customers. Is there a way to tell the Claude API which of our customers a request is for?**

Yes, through user profiles. A user profile is a record on the Claude API that stands for one of your end customers. You register the customer with the beta Create User Profile endpoint, `POST /v1/user_profiles`, and the response contains an `id`. That ID is what your platform then sends on the requests it makes for that customer. One call registers one end customer. The customer can be an individual end-user of your product (`access_type` of `application`, the default) or a company that you resell Claude access to (`access_type` of `passthrough`).